**I always thought evals must never go near production. Our Claude-powered service only really runs as a deployed endpoint, though, so am I stuck?**

You aren't stuck, and that belief is too strict. An eval runner for a Claude app can call the real production API or endpoint, provided it does so with test or mock user IDs. You gain the real code path, since each eval input travels through the same code that serves live requests. The test IDs attribute that traffic to a test account, which keeps it isolated and makes it easy to clean up afterward. One condition still applies: the method you pick has to be safe to run many times in a row. If it isn't, use a thin test-mode wrapper that mocks the production-touching dependencies.